The `single-agent-loop` skill in Anthropic's single-agent-loop-kit repository ships scripts written in plain Python 3 with no dependencies. Two of them read traces:

```text
scripts/coupling_map.py traces.jsonl
scripts/chain_coverage.py <traces> <flow dir> baseline
```

The first shows which subagents carry the traffic and which ones always run together. The second lists every set of agents that run together in production along with the eval tasks that cover it, and fails when a chain has none. The flow dir is the folder with one subfolder per eval variant.